**Before I enable Azure logging for Claude in Microsoft Foundry: who gains access to the content, and how much history is sensible to keep?**

You configure Azure's logging services inside your own Azure subscription. Switching them on does not give Microsoft or Anthropic access to your content beyond what is necessary for billing and service operation. As for history, Anthropic recommends logging activity on at least a 30-day rolling basis, so treat 30 days as the floor rather than a cap. That window serves two purposes: understanding your usage patterns and investigating potential issues. Azure Log Analytics is the tool for querying and analyzing the request/response logs that you collect.